You exported an `org:admin` access token in `ANTHROPIC_AUTH_TOKEN`, yet the `ant` CLI or your Anthropic SDK is sending an API key on Admin API calls that set up a Google Cloud Storage bucket as customer-owned storage (Enterprise Frontier Safeguards, beta). Look for a second credential in the environment. Given both a token and a key, these clients choose the key. The setup calls require the token, so the variable to remove is `ANTHROPIC_API_KEY`.

```bash
unset ANTHROPIC_API_KEY
```